Viewing OpenTelemetry destinations through the API is the access that `roles/claude.user` gives on Claude Models on Google Cloud (Anthropic managed); opening the Console and adding or changing destinations calls for `roles/claude.admin`. Users of Claude Platform on AWS get into the Console another way, by signing in through the AWS Console. On both of these platforms, and on the Claude API, the feature these destinations belong to, OpenTelemetry export of spans to an observability platform, has stable status.